**Models that keep earlier thinking in context**

Claude Opus 4.5 and later (Opus 5.6 included), Sonnet 4.6 and later, Haiku 5.5, Fable 5, 5.1 and 5.2, Mythos 5, 5.1 and 5.2, and Mythos Preview preserve thinking blocks from previous turns by default. For Claude API prompt caching, this means that a regular user message, one that isn't a tool result, can be sent with thinking enabled and the messages cache stays valid. Toggling thinking on or off between requests is a separate matter and still invalidates that cache on all models.